`document_path_to_markdown` is a tool on an example custom MCP (Model Context Protocol) server, and it shows how Claude Code treats the tools of a connected server. Asked to convert a document to markdown, Claude Code ran this tool on the file `mcp_docs.docx` and returned the content as markdown. The general rule is that once an MCP server is connected, Claude can use the server's tools automatically when a request calls for them.